Every check in Priya's test suite passes, so her manager wants to ship the loan-estimate assistant. She is uneasy, because pass or fail says nothing about how much the agent struggled on the way.

The sample report of the Claude Cookbook "Tool evaluation" recipe (September 2025, Python, model set to `claude-sonnet-4-6`) showed why that worry is reasonable. Its mortgage task asked for the monthly payment on $200,000 at 4.5% over 360 months and was marked correct with `1013.37`. Reaching it took 6 calculator calls and 19.65 seconds. The agent's Summary and Feedback described an error on `^` and failed attempts with rounding functions.

Priya can run her tool through the recipe and read past the Correct mark: the Tool Calls count, the Duration, the Summary and the Feedback reveal friction that a matching answer hides.